**Q: Managed hooks are on every laptop running Claude Desktop on 3P. Do they apply when a developer works on a remote server over SSH?**

They don't carry over. In an SSH remote session, Claude Code on the host doesn't read the device's managed settings, so the hooks you put in the laptop's Claude Code managed settings aren't picked up there. For a hook that has to run in every remote session, deploy Claude Code managed settings on the host in the same way you did on the device.

Hooks that come from plugins follow a different path: in an SSH session from Claude Desktop on 3P, plugin hooks run on the remote host, within limits.